**Messages API or Claude Managed Agents: which one am I supposed to build on?**

*I'm starting my first Claude project and keep seeing two products. How do I pick?*

Anthropic offers two ways to build with Claude, and the choice turns on who runs the agent loop. The Messages API gives you direct model prompting access. Pick it when you want to write a custom agent loop or need fine-grained control over what happens. Claude Managed Agents is a pre-built, configurable agent harness that runs in managed infrastructure, and it is best for long-running tasks and asynchronous work. If you plan to assemble each request and decide each next step in your own code, use the Messages API. A lengthy job that should proceed asynchronously fits Claude Managed Agents better.